"Bad password" is how a developer at a shipping-container depot reads the 401 that ends an install linking the yard map to Claude. The depot's outbound traffic passes through a forward proxy, which changes where to look first.

For a 401 during setup of an MCP tunnel in Claude Enterprise, begin by checking whether a forward proxy removes the `anthropic-beta` header. If it does, make the proxy pass the header and run setup again.

If the header arrives intact, run setup with a new token. The 401 then means that the setup token is no longer valid, or that the stored value is another credential, such as a connect token or a Developer API key. The separate setup message `it has no credential` leads to the same remedy: run setup with a new token.